A field geologist opens Claude Desktop on a site network and can't get a response, even though the company's model gateway is reachable. A colleague beside him, whose app has been open since the hotel, keeps working normally.

Their company manages Claude Desktop 3P with the Enterprise Admin Console, so Anthropic hosts the configuration and the app downloads it. If a device can't reach `api.anthropic.com` at launch, the app can't connect to the inference provider until it downloads that configuration. An app that is already running keeps working if the connection to Anthropic drops, which explains the colleague's working session.

The geologist needs a network that reaches `api.anthropic.com` so that the download succeeds, and IT should allow that host on networks where people launch the app.